**Minimum Claude Code version for Claude for Government?**

Version 2.1.336 or later. Connecting the Claude Code command-line tool to Claude for Government, where it is in early access, requires at least that release. To see what a device has installed, open a terminal and run:

```
claude --version
```

If the reported version is lower than 2.1.336, the device doesn't meet the requirement and needs a newer Claude Code for this setup. The managed settings for Claude for Government keep Claude Code's update checks off from the first launch, and they remain off after sign-in, so include the version check when you prepare macOS, Windows, or Linux devices.